A stored proxy, certificate authority, endpoint or credential value could otherwise redirect, intercept or re-authenticate the request Claude Code makes to confirm its server-managed settings. To prevent that, variables in those categories, such as `HTTPS_PROXY` or `ANTHROPIC_BASE_URL`, don't apply from the cache until the server has confirmed the session's payload. Values delivered to the device through `managed-settings.json` or MDM aren't held back. This protection is the withholding of variables in the cached server-managed `env` block.